# Runbook: triaging `prefix_diff.py` output for mixed-model Claude traffic

`prefix_diff.py` is the preserved-thinking migration script that compares pairs of Claude API requests for edits that would invalidate replayed `thinking` blocks. Its companion, the probe, measures what the API really does. Work through these steps when a conversation used more than one model.

**Step 1: set aside the switch labels.** `model_switch=A->B` marks the pair where the `model` field changed and is never a MISMATCH. Blocks dropped because a model couldn't read them appear in the probe as `model_drops=N` per turn and `model_drop_turns` per conversation, outside the prefix-break count.

**Step 2: check for omitted system messages.** A route may include a model that doesn't accept `role: "system"` messages. A correct harness leaves them out of that model's requests only, moves the instructions and tools still in force into its top-level `system` and `tools`, keeps the messages in storage, and sends the full history again to a model that accepts them. The diff can flag those pairs. When these messages are the sole difference, close the flag: it is not a finding.

**Step 3: check for per-model `system` or `tools`.** The script passes a round trip through a model that doesn't run the prefix check, recognized by its Claude API ID, when the return undoes the change. Beyond that case it has no knowledge of which models read each other's blocks. It flags the first switch, and it flags a return that replays new blocks from the other model, even where the API accepts them.

**Step 4: confirm Step 3 flags with the probe.** The API lets per-model text through when the other model's blocks carry no conversation record (observed with Claude Opus 5) and when the current model cannot read the blocks, since unreadable blocks skip the prefix check.